Two controls in claude.ai Security posture can both be absent from an organization's setup and still show opposite results. On an automatic or manual control, the difference comes from the attestation, the statement that a person recorded. The control showing `failed` may carry `control_failed`. The control showing `passed`, despite not being in place, has an attestation in effect saying that the organization accepts the risk, and its value is `accepted_risk`.